**What does `initial_events` do on session creation?**

*Saw this parameter in a colleague's Python script for our self-hosted Claude Managed Agents server.*

It delivers the session's first message in the same request that creates the session. Pass a `user.message` event, whose `content` is a list of blocks, next to `agent` and `environment_id`:

```python
import os

from anthropic import Anthropic

client = Anthropic()

session = client.beta.sessions.create(
    agent=os.environ["AGENT_ID"],
    environment_id=os.environ["ENVIRONMENT_ID"],
    initial_events=[
        {
            "type": "user.message",
            "content": [{"type": "text", "text": "Count the files in the working directory."}],
        },
    ],
)
print(session.id)
```

The client finds your server through `ANTHROPIC_BASE_URL` and `ANTHROPIC_API_KEY`. The printed ID starts with `sesn_`. The agent begins work at once, so no separate call is needed to send that first message.